**How long a Claude apps gateway token lasts**

One hour is the default life of a bearer token issued by the Claude apps gateway. Developers don't have to act when it runs out as long as the identity provider supplies refresh tokens, because the CLI renews it in the background ahead of expiry. Choosing a different value is a trade-off: lowering it speeds up deprovisioning, while raising it reduces calls to the identity provider. The setting is `session.ttl_hours` in `gateway.yaml`, and it can be omitted.